A grant-writing agency shares one drafting tool among several nonprofit clients and wants a monthly tally of how much each client consumed. At present the developer counts the words in each prompt and each draft, which is only an approximation.

The exact figures already come back with each Claude response. In the Anthropic Python SDK, the message that `client.messages.create()` returns has a `usage` property. It is a `Usage` object with two token counts for that request, `input_tokens` and `output_tokens`.

```python
from anthropic import Anthropic

client = Anthropic()

message = client.messages.create(
    max_tokens=1024,
    messages=[{"role": "user", "content": "Draft a mission statement for a food bank."}],
    model="claude-opus-5-6",
)
print(message.usage)
print(message.usage.input_tokens, message.usage.output_tokens)
```

A printed value has the form `Usage(input_tokens=25, output_tokens=13)`. The agency's tool can add those two numbers to the running totals of whichever client made the request.